A build engineer wants his Claude Code plugin recommended whenever a session's shell commands refer to the Terraform registry by URL. His first draft pastes the full address, `https://registry.terraform.io/`, straight from the browser.

The `hosts` relevance signal is the right tool, but that value has the wrong form. The signal matches hostnames seen in `http://` or `https://` URLs in Bash commands during the session, and each entry must be a bare lowercase hostname with no scheme, port or path. The corrected block in the plugin's `marketplace.json` entry is:

```json
"relevance": {
  "signals": {
    "hosts": ["registry.terraform.io"]
  }
}
```

The comparison is exact and case-insensitive, so each additional hostname needs an entry of its own. The field allows 20 entries of 128 characters each, and going over that limit invalidates the plugin entry. Terminal users see suggestions only from an allowlisted marketplace.